`fatal error C1083: Cannot open include file: 'json/json.h': No such file or directory` in a Zoom Video SDK for Windows project means that the jsoncpp library is not installed or is not in the include path. The Zoom plugin's Build Errors Guide fixes it by installing vcpkg and using it to install jsoncpp:

```powershell
# Install vcpkg
git clone https://github.com/Microsoft/vcpkg.git C:\vcpkg
cd C:\vcpkg
.\bootstrap-vcpkg.bat
.\vcpkg integrate install

# Install jsoncpp
.\vcpkg install jsoncpp:x64-windows
```

Afterwards, `C:\vcpkg\packages\jsoncpp_x64-windows\include` is added to Additional Include Directories.